**Change request to the network team: egress for an MCP tunnel on Kubernetes**

*What is being deployed.* The platform group plans to install Anthropic's Helm chart for MCP tunnels, published at `oci://us-docker.pkg.dev/anthropic-public-registry/charts/mcp-tunnel`. The chart runs the entire tunnel stack as a single Kubernetes Deployment and attaches it to a tunnel, which lets Claude reach our MCP servers. MCP tunnels on Claude Platform are in research preview, and we obtained access through the form at claude.com/form/mcp-tunnels.

*Outbound rules requested from the cluster.*

| Destination | Port | Protocol |
| --- | --- | --- |
| `api.anthropic.com` | 443 | TCP |
| Tunnel edge | 7844 | TCP and UDP |

Please open 7844 for both protocols, since a TCP-only rule does not meet the requirement.

*Paths to upstream servers.* An upstream server is an MCP server that sits behind the tunnel. Each one gets a name-to-URL entry under `gateway.config.routes` in the chart's `values.yaml`, and it has to be running and reachable from the cluster at that address. Ours are:

```yaml
gateway:
  config:
    routes:
      docs: http://docs-mcp.internal:8080
      search: http://search-mcp.internal:8080
```

Claude will address them as `docs.<your-tunnel-domain>` and `search.<your-tunnel-domain>`. Please confirm that the cluster can connect to both hosts on port 8080.

*One question for you.* Which range does this cluster use as its Service CIDR? Some managed Kubernetes distributions allocate it outside the standard private ranges. The tunnel stack validates upstream IPs, so if any route targets an in-cluster Service in such a range, we will add `gateway.config.upstream.allowed_ips` to `values.yaml`.